**Q: When do MCP write tools need manual approval in Claude Managed Agents?**

Consider an agent in Claude Managed Agents (beta) that reads MCP results or repository files and also holds MCP tools that write. What it reads is untrusted, since people outside your team can author it, and that text can tell the agent to call a writing tool.

Put a writing MCP tool on `always_ask`, the permission policy that holds each call for approval, in either of two cases. One is when you cannot undo the tool's changes. The other is when text inside a tool result should not be sufficient to make the tool run. Separately, enable just the tools the agent needs, because an MCP toolset enables all of its server's tools by default.